Hundreds of ad agencies generate campaign copy through one startup's product, and all of it reaches the Claude API from the startup's single organization. The founder worries that one agency misusing the tool could get every agency cut off.

User profiles on Claude Platform address that scope. A user profile stands for one end customer and has an opaque ID that starts with `uprof_`. When each request made for an agency carries that agency's ID, Anthropic can tell its traffic apart from the startup's own usage and from the other agencies' traffic. A safety enforcement action, such as a restriction or a ban, can then apply to that one user profile instead of the whole organization.

The startup creates one user profile per agency with `POST /v1/user_profiles`, keeps the returned ID, sends it on every request for that agency, and checks that the requests carry it.